**Silencing the long-request error does not extend a short timeout (Python)**

Imagine a non-streaming Claude API request that is expected to run for a quarter of an hour. The Anthropic Python SDK rejects it, since the expected duration is beyond approximately 10 minutes. A developer sets `timeout=20.0` on the client and the rejection disappears, because any client-level or request-level `timeout` override turns it off. The request still outlasts its timeout, so the client closes the connection and retries with no response in hand. The other way to disable the rejection is `stream=True`. The exception involved is a `ValueError`.